**What stands between a brand-new Linked billing app and real customers?**

*I'm planning a timeline and would love the stages in order. We might be moving to invoices from Anthropic, if that matters.*

It does matter, at the last stage. Linked billing is in beta on Claude Platform, and an app moves through it like this:

1. **Testing.** Every new app begins here. Only the test users you name can link their organizations to it.
2. **Domain proof and publishing.** You prove your domain and publish the app.
3. **Review.** Anthropic reviews the app.

Once the app is live, any eligible customer can link to it. The exception concerns step 3: when Anthropic invoices your organization for its API usage, your app skips the review.